A developer at a private equity firm is automating portfolio review decks and needs to write several lines into a slide's main text area. The ppt-template-creator skill in Anthropic's anthropics/financial-services repository gives a python-pptx pattern for this. It finds the body placeholder by `placeholder_format.idx`, takes its text frame, and clears every existing paragraph. The first item goes into `tf.paragraphs[0]`, and each remaining item gets a new paragraph from `tf.add_paragraph()`. Here `content` is a list of `(text, level)` tuples, and `[CONTENT_IDX]` is a bracketed value filled in from analysis of the template.

```python
for shape in slide.shapes:
    if hasattr(shape, 'placeholder_format'):
        idx = shape.placeholder_format.idx
        if idx == [CONTENT_IDX]:
            tf = shape.text_frame
            for para in tf.paragraphs:
                para.clear()

            content = [
                ("Section Header", 0),
                ("First bullet point", 1),
                ("Second bullet point", 1),
            ]

            tf.paragraphs[0].text = content[0][0]
            tf.paragraphs[0].level = content[0][1]
            for text, level in content[1:]:
                p = tf.add_paragraph()
                p.text = text
                p.level = level
```